**`mid-conversation-tool-changes-2026-07-01` and revised tools**

In the Claude API beta `mid-conversation-tool-changes-2026-07-01`, `tool_addition` works by reference, so it cannot say "the same tool, now with a different description". A connector whose tool list changes on reconnect has no natural append-only form either. This matters on models with preserved thinking, such as Claude Fable 5.2, where each thinking block is bound to the set of `tools`. A strict workaround exists: declare the revised tool under a new name with `defer_loading: true`, announce that name with `tool_addition`, and withdraw the old name with `tool_removal`.